Claude Code slash commands, which are prompts saved as Markdown files, provide four things according to the command-development skill in Anthropic's plugin-dev plugin. The first is reusability, summarized as "Define once, use repeatedly". The second is consistency, meaning that common workflows are standardized. Sharing comes third, since commands can be distributed across a team or across projects. The last is efficiency, which the skill describes as quick access to complex prompts.